When many Claude Managed Agents share a workspace, pinning each one is not the recommended approach. Most can stay unpinned and pick up their geography from the workspace, which calls for a correct `default_inference_geo` in the Admin API's `data_residency` block. Some agents need a geography that does not shift if that default changes after launch. Those agents should carry their own `inference_geo` in the `model` config, a beta setting enforced on each turn.